**First time writing progress updates for an async tool. What goes in `content`, and how do I wrap up once I've run out of things to say?**

A progress update on the Claude API is a `running` result sent while the job continues. Its `content` should state that the work is still running and include the job ID. Beyond the ID, send only output that you haven't sent before.

For the ending, suppose your last update already carried the final lines of output. Still close the call with a final result that has brief `content`, for example `Job 12 has finished.` The API does accept a `completed` result with no `content`, but Claude might then call the `wait` tool expecting more output.